Credential-level `allowed_hosts`, found in the `networking` object of a Claude Managed Agents (beta) vault credential, selects the requests that receive the secret. It does not grant permission to make those requests; reaching a domain also requires allowing it at the environment level. A secret-substituted request succeeds only when both levels include the domain, each either through `unrestricted` networking or by naming the domain in `allowed_hosts`.